A team that allows each Claude Managed Agents session $25.00 at public list rates writes that allowance in cents, as the string `"2500"`, and supplies it in the same Python SDK call that names the agent and environment:

```python
session = client.beta.sessions.create(
    agent=AGENT_ID,
    environment_id=ENVIRONMENT_ID,
    budget={"type": "limit", "max_list_cost": {"amount": "2500", "currency": "USD"}},
)
```

The only value that `type` ever takes is `"limit"`. The parameter that carries these settings is `budget`, and the hard cap that it creates is the session budget.